**Q: So the shopping agent in Anthropic's commerce blueprint processes the customer's payment itself, right?**

A: It doesn't. Anthropic's blueprint for commerce agents on Claude leaves payment to the company deploying the agent, which can use its existing checkout or an agentic payments provider. What the blueprint does supply is a set of integration points for the catalog, cart, checkout, customer preferences and order history. The shopping agent lives inside the company's own app or website, where it builds the customer's cart and hands that cart to checkout.